**Decision guide: which kind of prompt fits your Word document?**

Claude for Word is an add-in that puts Claude inside Microsoft Word, generally available to Pro, Max, Team, and Enterprise plans. Anthropic publishes sample prompts for four use cases, and identifying yours points to a starting prompt.

**The other side returned a contract with revisions.** This is legal contract review. Ask "What did the counterparty change, and which revisions are dealbreakers?" Take care with such files: documents from external sources, including counterparty files, can hide prompt injection, which is malicious instruction text meant to trick Claude into unintended actions. Use the add-in only with documents you trust.

**An investment memo has a vague argument.** This is finance memo drafting. You can refine the existing draft by telling Claude which point is weak and which data should support it: "Too generic on point two. Use the customer count from the deck."

**The content is settled and you want errors caught.** This is document QA and consistency. "Proofread for spelling, grammar, and punctuation" covers the mechanics of the text.

**The content is right but the writing is heavy.** This is general document editing. Choose "Tighten section 4 and drop the passive voice" when one section is wordy. Choose "Rewrite this for a non-technical audience" when the readers are not specialists.

The last two cases differ in what they ask for. A proofreading prompt checks the quality of the text as written, whereas an editing prompt asks Claude to tighten or restructure the prose. For final client deliverables in any of the four cases, Claude for Word is not recommended without human review.